**Q: I'm not in school anymore. I have a job interview coming up and a certification later on. Am I right that Kuliko AI is meant for people like me too, and not only for students sitting exams?**

Yes. Kuliko AI, a study plugin in the Claude marketplace, names four kinds of occasion in its listing: exams, interviews, presentations and certifications. Both of your goals are on that list. Kuliko also says that the product suits different amounts of material, from reviewing one chapter to mastering a whole course. By its own description, then, it covers a short review session as well as a long stretch of study.